**Production timing logs after cutover**

Production timing logs have a job once a measured latency search is over. The search compares many changes to a Claude API workload on an eval and reports seconds at a chosen percentile. When the workload has been cut over to the chosen configuration, the logs are checked, and they are read at that same chosen percentile.